**Checking retention before moving to Claude Opus 5.6**

A market research firm calls Claude through a cloud platform to analyze survey results. The developer wants to try the newer Opus model and assumes that swapping the model name is the whole job, with the account's data settings needing no attention.

Claude Opus 5.6 (`claude-opus-5-6`) carries a data retention condition. The model requires 30-day data retention, and the exception is an organization that is eligible to use it with zero data retention, abbreviated ZDR.

Two groups should confirm that they meet the requirement: organizations that use ZDR, and organizations that reach Claude through a cloud platform. The research firm falls in the second group, so the developer verifies the retention requirement before switching traffic. An organization already on ZDR makes the same check, because the exception depends on being eligible to use Claude Opus 5.6 with ZDR.